**Turning Claude app outputs into scores, by cost**

Each output that a Claude-powered app produces in an eval has to become a score or a pass/fail, and the ways to get there differ in cost. Code that tests the answer is free, and this is the programmatic check. Roughly next comes a judge choosing between two candidates, called pairwise blind comparison. After that, a Claude call rates one output against criteria, which is the model-graded pointwise rubric. The costliest option in this rough ordering is a person grading selected cases, known as the human spot-check.